**Q: I assumed the Descript plugin for Claude only does transcription. Is that all it handles?**

No, transcription is one of several things it does. According to Descript's listing in the Claude marketplace, the editor can transcribe recordings, remove filler words and retakes, improve audio, add captions, and apply brand styles. That list covers cleanup of the spoken content (filler words and retakes), sound quality, and presentation (captions and brand styles), in addition to producing a transcript. The listing presents Descript as a video and podcast editor directed from Claude, where you describe the edit you want, for example a cleaned-up podcast episode.